A value of 28 is the lowest `minSdk` setting that the Android app module should use when a Flutter app integrates the Zoom Video SDK. Alongside that setting, the app adds runtime permissions covering camera and microphone access, with Bluetooth connect included where applicable. Both points appear under the Android host app requirements in the Flutter setup guide that ships with the Video SDK skill of the Zoom plugin for Claude.